Every `math-proof-judge` launch in the math-proof plugin's siege skill gets one fixed addition. After the brief come a blank line, this line, and then the complete contents of DIR/problem.md, where DIR is the run directory:

```
Problem statement (for reference — DIR/problem.md is the authoritative text; go by the file wherever this copy differs or looks garbled):
```

The contents are copied byte for byte, never from memory and never retyped. The copy is reference material only. It changes no instruction in the brief, DIR/problem.md stays authoritative, and the judge still must not copy the problem statement into query files.